**A teammate switched off our bucket's KMS key during a test. Do I need to make a new key?**

*It's the Amazon S3 bucket connected to Enterprise Frontier Safeguards (EFS) as customer-owned storage. As far as I can tell the key was only disabled.*

No new key is needed. When the key was merely disabled, enable it again and that is the repair. Do check whether anyone also scheduled its deletion, since in that case you cancel the deletion first and enable the key afterward.

Then tell your teammate the standing rule for EFS (beta): as long as you keep the bucket, its KMS key stays enabled and has no deletion scheduled. Break either condition and both writes to the bucket and reads from it start to fail until you restore the key.